**Questions and answers: vim mode and keybindings in Claude Code**

*How is vim mode switched on?*
Open `/config` in Claude Code and change the Editor mode setting.

*Does vim mode replace the shortcuts in `~/.claude/keybindings.json`?*
No. The two systems run independently and at different levels. Vim mode acts on the text input, where it handles modes, motions and cursor movement. Keybindings act on components, where they trigger actions such as toggling todos or submitting a message.

*Do Ctrl shortcuts still work with vim mode on?*
Most Ctrl+key shortcuts pass through vim mode to the keybinding system.

*Why did Escape not cancel anything in the chat input?*
In vim mode, Escape switches from INSERT mode to NORMAL mode. It does not trigger the `chat:cancel` action.

*What do `?` and `/` do in NORMAL mode?*
Pressing `?` shows the help menu. Pressing `/` opens history search, which is what Ctrl+R does in standard mode.

*Can vim keys be remapped in the keybindings file?*
They cannot. The keybindings file has no control over vim keys.

*Is there any way to leave INSERT mode by typing `jj`?*
Yes, through a setting. `vimInsertModeRemaps` maps a two-key INSERT-mode sequence such as `jj` to Escape, so that is the place to configure it instead of `~/.claude/keybindings.json`.